**Does the Box plugin cover the task? A decision guide**

A person who keeps material in Box and works in Claude Code can check a task against what the Box plugin's listing claims. The plugin appears in the Claude plugin marketplace on claude.com, where it is presented as a way to find, analyze and create with Box content in Claude. The questions below follow the abilities that the listing states.

*Is the task to locate something?* The listing includes searching files among the things the plugin allows directly from Claude Code.

*Is the task to put content in order?* Organizing folders is on the list as well.

*Does the task involve colleagues?* The listing says that users can collaborate with their team through the plugin.

*Is there a question to be answered?* For this the listing points to Box AI, which it says users can call on to answer questions.

*Is a document too long to read in full?* Summarizing documents is the second Box AI use that the listing names.

*Does information need to be pulled out of Box content?* Extracting data is the third job the listing assigns to Box AI.

A yes to any of these six questions means the task matches something the marketplace listing describes. In each case the listing's claim is the same: the user does the work on Box content from Claude Code, without leaving their workflow.